`/diff` in Claude Code shows a separate tab for each repository in a session, including one brought in with `/add-dir`. The command also works in sessions that were started in a folder holding several repositories. Both changes shipped the week of December 14–18, 2026, according to Anthropic's changelog.

```
/add-dir
/diff
```